**In Anthropic's PDF form example for Agent Skills, where does `fields.json` come from, and at what point is it safe to fill the form?**

The first of five steps creates it, and filling waits until validation errors are fixed. The workflow, written for a Skill with bundled scripts, runs in this order:

1. Analyze the form. The script extracts the form fields and their locations and saves them to `fields.json`.
2. Edit `fields.json` to add a value for each field.
3. Validate the mapping, and fix any errors before continuing.
4. Fill the form.
5. Verify the output.

Every step except the second is a command:

```bash
python scripts/analyze_form.py input.pdf
python scripts/validate_fields.py fields.json
python scripts/fill_form.py input.pdf fields.json output.pdf
python scripts/verify_output.py output.pdf
```

If the final verification fails, Claude returns to Step 2 and reworks the mapping.